**Inside an EFS bucket: encryption, expiry and access**

Customer-owned storage, part of the Enterprise Frontier Safeguards (EFS) beta, places a workspace's Sealed Safety Data in a bucket that the customer owns. On Google Cloud, a Terraform file downloaded from the Claude Console defines that bucket and its surroundings: the bucket itself, a Cloud KMS key with the `HSM` protection level to encrypt it, custom roles, and grants to Anthropic's accounts. The same file prepares the bucket to hold Transcripts and Safety Cases.

Organization policies have to leave room for this design. For the key, `constraints/cloudkms.allowedProtectionLevels` must allow `HSM` and `constraints/gcp.restrictCmekCryptoKeyProjects` must allow the project. For the bucket, `constraints/gcp.resourceLocations` must allow its region, `constraints/storage.softDeletePolicySeconds` must allow 0, and `constraints/storage.retentionPolicySeconds` must not apply to the project at all.

Expiry happens in two stages, both carried out by the bucket's own lifecycle rules. An object of Sealed Safety Data is deleted after it is 28 days old, and it is permanently removed at least a day after that.

Access follows project roles. A person with the Viewer role on the project can download the objects in every bucket of that project, Transcripts and Safety Case files included. Those two kinds of file are not sealed, so whoever downloads them can read them. People with the Editor or Owner role can go further and change or delete objects. Sharing one project among several Anthropic organizations is appropriate only when that level of access is acceptable.